# Questions about `sshHostProgramsPreinstalled` in Claude Desktop

**What does the key change?**
For SSH remote sessions, Claude Desktop runs two programs on the host, a remote server and Claude Code. Setting the key to `true` stops the app from uploading either of them. It runs the copies in `/usr/libexec/claude-desktop-ssh` on the host, a folder owned by root.

**Which app versions support it?**
Claude Desktop 6.6395.0 or later supports the key. On a Mac, the minimum is 6.6395.1.

**Do the preinstalled programs have to be one exact version?**
That depends on the app. Releases before 19.39161.1 need exactly one version of the remote server and exactly one version of Claude Code. Starting with 19.39161.1, Claude Desktop accepts older copies as well.

**Will the preinstalled Claude Code update in the background?**
No. While the key is on, Claude Desktop launches Claude Code with its background updates disabled.

**A user on Amazon Bedrock ran `/resume` and couldn't continue a session saved on the host. Is that expected?**
Yes. With the key on, Amazon Bedrock users can't use `/resume` for sessions that are saved on the SSH host.

**Root owns the folder, so is the SSH user's account now confined?**
No. Other code running under that account isn't restricted by the key, so the key doesn't serve as a security boundary against the account.